Lena's veterinary clinic pays staff through QuickBooks Payroll rather than Gusto. She suspects that makes her a second-tier user who gets thinner checks on her timecards.

The payroll-prep skill in Anthropic's small-business plugin treats QuickBooks Payroll as a first-class source, not a fallback, and pulls the same fields from it. QuickBooks Payroll carries:

- the full employee roster, with pay type, rate and frequency, employment status and PTO policy balances
- the pay schedule and its frequency
- the last completed run, with each employee's gross pay, hours and tax lines

Where hours came from a timesheet, the record says so. That detail is what the skill's anomaly checks need, the step that flags problems such as missed punches and rate changes since the last run. Lena's clinic can therefore be prepared straight from its QuickBooks Payroll connection.